A design for a Bedrock application on Claude Mythos 5.2 or Claude Fable 5.2 may assume that some form of compaction will be available. Four such assumptions lack backing, because Anthropic's docs list neither model on Amazon Bedrock for the features involved. Three are kinds of compaction: on-demand, background and keep-tail. The fourth item to avoid depending on is the tool runner compaction helper.